Previewing delta quote metrics and subscriptions in Zoom Commerce falls under a write scope, alongside creating, updating and submitting a subscription quote for provisioning. Only two quote operations fall under a read scope: retrieving all quotes for a Zoom partner, and retrieving one quote's details by its quote reference ID. In the granular OAuth scopes reference of the Zoom plugin (anthropics/knowledge-work-plugins), the first group uses `zoom_commerce:write:quote:admin` and the second uses `zoom_commerce:read:quote:admin`.